**I spent a week back on our cloud provider in Claude Desktop. When I return to Claude Enterprise, does everything new just follow me?**

Only part of it does. Where IT lets you switch between the two, return by choosing **Log out** from the account menu and clicking **Or sign in with Claude.ai** on the welcome screen. Claude restarts, you sign in, and your Claude Enterprise work is where you left it. Projects and scheduled tasks that you created with the cloud provider show up as well.

Chats and sessions you started with the cloud provider don't come over by themselves. Open **Settings > Privacy > Import** and click **Import…** to add them. On the same page, click **Add to memory** until **Notes from Cowork** disappears, which requires memory to be on.